**Running a deployment every weekday morning**

A daily order report that should run each weekday morning in Los Angeles time can be expressed as a cron expression paired with a time zone:

```json
{"type": "cron", "expression": "0 9 * * 1-5", "timezone": "America/Los_Angeles"}
```

When the Claude API returns the deployment, the most recent run's time appears as `last_run_at` and the next run times as the array `upcoming_runs_at`. In the Claude Managed Agents beta, all of this lives in the deployment's `schedule` field.